**`served_version_id`**

`served_version_id` is a string field of the `BetaPlugin` object in the Plugins API, which is available to Claude Enterprise organizations only. It holds the ID of the Plugin version that claude.ai serves to the organization's members. The object is returned, for example, by Create Plugin (`POST /v1/organizations/plugins`). A sample value looks like this:

```json
"served_version_id": "pluginver_01K9wPcHd4Rm2Tx8Vq6Ln3Sb"
```